**Q: For a big batch of edits, the Unreal Engine Skills plugin fires off its Unreal Editor calls in parallel, right?**

No, it runs them one after another. Serial execution is one of the built-in safety rules of Unreal Engine Skills, the Claude Code plugin that controls Unreal Editor via the Model Context Protocol (MCP). The marketplace listing gives the reason: serial execution is there to avoid game-thread deadlocks. Two other safety rules are enforced alongside it. Bulk changes get a save before and a save after, which is relevant to a large batch like yours. The plugin also enforces compilation wait guards.